The sidebar in the Claude app cannot currently be disabled completely. What it does support is being opened and closed, using the button at the top left of the sidebar. Clicking that button closes the sidebar when it is open and opens it when it is closed.